**Questions and Answers on the Scale of Intuit's TurboTax Deployment of Claude**

*What kind of customer is Intuit?*
In Anthropic's case study, Intuit appears as a financial services company of large size, located in North America, and the product listed for it is the Claude Platform.

*How many people does TurboTax reach?*
Millions of Americans use TurboTax, Intuit's flagship product, to accurately prepare and file their taxes each year.

*How much tax material stands behind the product?*
More than 100,000 pages are codified in Intuit's tax engine, among them descriptions and interpretations of the tax code. The engine also codifies more than 15,000 tax forms, both federal and state, for individual and business filers in the U.S.

*Why did scaling matter so much for this deployment?*
People file their taxes on a concentrated set of days, so demand peaks. Anthropic's case study reports that Claude was able to scale to meet it, serving millions of customers during peak tax season, and that Intuit could depend on Claude's safety, security and reliability. These are the case study's claims, and it does not say which Claude model version was involved.

*What has Intuit said about later Claude models?*
Looking ahead, Nhung Ho, Vice President of AI at Intuit, said: "We are incredibly excited about Anthropic's current Claude models and future developments, as each advancement has the potential to unlock more capabilities."